Sailors ask a regatta app about conditions and local start times, and the app hands Claude two functions on every call. The developer wants those descriptions reused between calls but cannot tell where the setting belongs: inside the schema, or beside it?

For prompt caching in the Claude Messages API, `cache_control` is a top-level key of the tool object, alongside `name`, `description` and `input_schema`. It goes on the last tool only. In this request body for `claude-opus-5-6`, `get_time` carries the marker, `get_weather` has none, and both are cached as one prefix:

```json
{
  "model": "claude-opus-5-6",
  "max_tokens": 1024,
  "tools": [
    {
      "name": "get_weather",
      "description": "Get the current weather in a given location",
      "input_schema": {
        "type": "object",
        "properties": { "location": { "type": "string" } },
        "required": ["location"]
      }
    },
    {
      "name": "get_time",
      "description": "Get the current time in a given time zone",
      "input_schema": {
        "type": "object",
        "properties": { "timezone": { "type": "string" } },
        "required": ["timezone"]
      },
      "cache_control": { "type": "ephemeral" }
    }
  ],
  "messages": [{ "role": "user", "content": "What is the weather and time in Auckland?" }]
}
```